Two days after IT reversed a restore of his Claude history on Windows, Anil, a project manager, realizes that he needs a conversation from the period when the older history was active. His administrator, Beth, kept the folders she moved out.

Whether Claude for M365 can get that store back depends on the folder names. If the moved set includes a `.leveldb` folder, Beth can use it, together with any moved `.blob` folder, as the earlier store. She then repeats the whole Windows restore: back up and list the stores, find the folder Office uses now, and swap. She can't reuse the old path unchecked, because Office can change its folder after an update.

A moved folder named exactly `https_pivot.claude.ai_0` is different. It holds a newer-format store that the restore steps can't restore, and Beth must not copy it in.